**Comparing three groups of tools in the Revolut X plugin for Claude**

Revolut LTD.'s Revolut X plugin, listed in the Claude marketplace, offers tools whose names often begin with the same `get_` prefix, so it helps to sort them by subject. Three groups serve the trading side of the plugin: market data, account and orders, and strategy testing.

| Group | Count | Tools |
|---|---|---|
| Market data | 6 | `get_currencies`, `get_currency_pairs`, `get_order_book`, `get_tickers`, `get_candles`, `get_public_trades` |
| Account and orders | 5 | `get_balances`, `get_active_orders`, `get_historical_orders`, `get_order_fills`, `get_order_by_id` |
| Strategy testing | 2 | `grid_backtest`, `grid_optimize` |

The first two groups differ in what they are about. Market data tools name features of the market itself, such as currencies, pairs, tickers, candles and public trades. Account and order tools name balances and orders, which line up with the plugin's stated purposes of checking balances and viewing orders on Revolut X.

One name can mislead. Although `get_order_book` contains the word "order", it sits with the market data tools, while `get_active_orders`, `get_historical_orders`, `get_order_fills` and `get_order_by_id` sit with `get_balances` in the account group.

The strategy group is the smallest and the easiest to recognize, because its two tools start with `grid_` instead of `get_`. The plugin lets users backtest trading strategies, that is, try a strategy against past market data, and `grid_backtest` and `grid_optimize` are the tools that accompany that ability.